A freelance web developer sees a Claude Code configuration error at startup and combs through his `settings.json` files and `.mcp.json`, finding nothing broken. He is reading the wrong files.

The error names `~/.claude.json`, a separate file in his home directory. Claude Code keeps his account details, his MCP servers and per-project state there. The MCP servers include those with `user` and `local` scope. His `settings.json` files and `.mcp.json` are different files.

Knowing the contents tells him what is at stake during repair. With no file at `~/.claude.json`, Claude Code starts with default settings and none of what the file held. If no copy has his configuration, he adds his MCP servers again with `claude mcp add`. Backup copies, when they exist, are in `~/.claude/backups/`.